**Q: I've been using Claude on my own for a while. My understanding is that it's only meant for individuals, so my coworkers and I can't really use it together. Is that right?**

No, that belief is mistaken. Anthropic offers Claude, its AI assistant, for two kinds of use. One is personal use, which is how you have been working with it so far. The other is collaborative: you can create a Team account, which Anthropic describes on claude.com as the way to collaborate with your teammates. Team is also the name of one of Claude's pricing plans. An individual can therefore keep using Claude alone, and a group of coworkers who want to work together can do so through a Team account.